**A submission asks for too much**

Fatima is an owner of her company's Claude organization. An accountant has submitted a month-end close plugin (a package of skills and connectors) and marked it Required. Fatima likes the work but thinks only the finance group needs it, and only as an option.

She can make both adjustments herself. On Team and Enterprise plans, when an organization requires review of published Claude plugins, an owner or someone with permission to review requests checks each plugin before it's published. The submitter's choice among Available to install, Installed by default and Required is a proposal. The reviewer sees it preselected and can change it.

The reviewer also chooses who gets the plugin: everyone or specific groups. Fatima switches the offer to Available to install and selects the finance group.